Access widens step by step from a handful of people to the whole company. First, 2–4 trusted designers and design leads build the design system and product templates, and they check generated output for brand consistency before anyone moves on. Next, the full design team tries the system on real projects to stress-test it. Product managers, UX researchers, and adjacent functions come third. The entire organization, or specific departments, comes last. These are the four phases Anthropic recommends for rolling out Claude Design.